**I'm terrible at coming up with project ideas on the spot. Did the Code w/ Claude 2026 Makers Station give people any suggestions for what to make on the M5Stack Cardputer?**

Yes, the Makers Station page offered three examples of things to ask Claude for. One was a magic 8-ball that gives an answer when you shake it. Another was a pocket weather report. The third was a pixel pet that wiggles while Claude is thinking. These were posed as possibilities, each ending in a question mark, within a broader invitation to tell Claude what to build. Whichever idea a participant picked, the process was the same: describe it in Claude Code, and Claude would write the code and flash it onto the Cardputer.